**Worked example: tracing one turn through a Managed Agents event loop**

Suppose a Claude Managed Agents session runs a support agent with a custom tool, meaning a tool that your client executes, which looks up orders. Your TypeScript client reads the session's event stream, opened through `client.beta.sessions.events.stream`, with this loop, where `handle()` is your own function:

```ts
const stream = await client.beta.sessions.events.stream(session.id)
// ...send the user.message that starts the turn...

for await (const event of stream) {
  handle(event)
  if (event.type === 'session.status_terminated') break
  if (event.type === 'session.status_idle') {
    if (event.stop_reason.type === 'requires_action') continue
    break
  }
}
```

First the agent calls the lookup tool, and `agent.custom_tool_use` arrives. A `session.status_idle` event follows with `stop_reason.type` set to `requires_action`. That value says the agent is waiting for the client to send something, here a `user.custom_tool_result`, so the loop continues while your code supplies the result. The agent then finishes its reply, a second idle event arrives with `end_turn`, which marks normal completion, and the loop breaks.

A loop that broke on the first idle event would have left the agent waiting mid-turn. Idle is often a passing state: a session also enters it between parallel tool executions and while a `user.tool_confirmation` is outstanding.

The stop reason takes one of four values: `requires_action`, `end_turn`, `retries_exhausted` or `budget_reached`. The loop above exits on the last three. The `continue` branch has one exception. In a self-hosted sandbox, `requires_action` with no tool call pending points to a worker failure, and the client has to report it instead of waiting.